**Worked Example: Cache-Heavy Requests Rejected in a Claude API Workspace**

Suppose a team's requests to the Claude API read most of their input from the cache. Some of those requests are being rejected in one workspace, yet the organization's input-token limit still has room. The beta workspace rate limits endpoints offer a way to look into this.

**Step 1: List the workspace's limits.** List Workspace Rate Limits returns the rate limits of one workspace:

```
GET /v1/organizations/workspaces/{workspace_id}/rate_limits
```

**Step 2: Consider the limiter type.** Two types count input tokens differently. The `input_tokens_per_minute` type includes every input token, and cache reads are part of that total. The `input_tokens_per_minute_cache_aware` type excludes cache reads. As an illustration, take a request with 10,000 input tokens, of which 9,000 are cache reads. The first type counts all 10,000, and the second leaves out the 9,000 cache reads.

**Step 3: Match the symptom to the cause.** A workspace limit of type `input_tokens_per_minute` can produce this pattern. Since cache reads count toward it, it can turn away requests that draw mostly on the cache before the organization's limit is used up.

**Step 4: Change the override if needed.** Set Workspace Rate Limits works on one rate-limit group in a workspace, where it either sets rate-limit overrides or clears them:

```
POST /v1/organizations/workspaces/{workspace_id}/rate_limits/{rate_limit_id}
```

Whatever override the team sets, the organization's limit continues to apply alongside the workspace's input-token limit.